**If business teams at World Wide Technology build their own tools in Claude, doesn't that cut IT out completely?**

It doesn't; IT's role moves to a later stage. In Anthropic's case study of World Wide Technology (WWT), business teams prototype the tools they need in Claude, and IT takes the ones that prove themselves and hardens them into enterprise applications. Greg Schloemann, VP in WWT's AI Transformation Office, said that letting the people who own a process build it first shows IT how the work really runs. The question then becomes how to harden that prototype into something every employee can use.